# Code Review: The Wrong ID in Anthropic Go SDK Workspace Calls

A pull request against an admin tool written with the Anthropic Go SDK contained these calls. The params variables were built earlier in the file.

```go
limits, err := client.Organization.Workspaces.RateLimits.List(ctx, workspaceID, limitListParams)
limit, err := client.Organization.Workspaces.RateLimits.Update(ctx, workspaceID, limitUpdateParams)
member, err := client.Organization.Workspaces.Members.Update(ctx, workspaceID, memberUpdateParams)
account, err := client.Organization.Workspaces.ServiceAccounts.Get(ctx, workspaceID, accountGetParams)
```

**Line 1 is correct.** `RateLimits.List` does take the workspace ID, along with `anthropic.OrganizationWorkspaceRateLimitListParams`. It calls GET /v1/organizations/workspaces/{workspace_id}/rate_limits and returns `*pagination.PageCursor[anthropic.WorkspaceRateLimit]`.

**Line 2 passes the wrong string.** `RateLimits.Update` expects `rateLimitID`, followed by `anthropic.OrganizationWorkspaceRateLimitUpdateParams`. It posts to /v1/organizations/workspaces/{workspace_id}/rate_limits/{rate_limit_id} and returns `*anthropic.WorkspaceRateLimit`.

**Line 3 repeats the mistake.** `Members.Get`, `Members.Update` and `Members.Remove` all take `userID`. They send GET, POST and DELETE to /v1/organizations/workspaces/{workspace_id}/members/{user_id}, using `anthropic.OrganizationWorkspaceMemberGetParams`, `OrganizationWorkspaceMemberUpdateParams` and `OrganizationWorkspaceMemberRemoveParams`. The first two return `*anthropic.WorkspaceMember`, and `Remove` returns `*anthropic.OrganizationWorkspaceMemberRemoveResponse`.

**Line 4 needs `serviceAccountID`.** That holds for `ServiceAccounts.Get`, `.Update` and `.Remove`, which send GET, POST and DELETE to /v1/organizations/workspaces/{workspace_id}/service_accounts/{service_account_id}. Their params types are `anthropic.OrganizationWorkspaceServiceAccountGetParams`, `OrganizationWorkspaceServiceAccountUpdateParams` and `OrganizationWorkspaceServiceAccountRemoveParams`. `Get` and `Update` yield `*anthropic.ServiceAccountWorkspaceMember`, while `Remove` yields `*anthropic.OrganizationWorkspaceServiceAccountRemoveResponse`.

All of these IDs are declared as `string`, so the Go compiler accepts the swap. In each of the three faulty calls, the positional argument should be the last ID in the path:

```go
limit, err := client.Organization.Workspaces.RateLimits.Update(ctx, rateLimitID, limitUpdateParams)
member, err := client.Organization.Workspaces.Members.Update(ctx, userID, memberUpdateParams)
account, err := client.Organization.Workspaces.ServiceAccounts.Get(ctx, serviceAccountID, accountGetParams)
```